**Q: I put `"matcher": "Bash"` on my `Stop` hook in Claude Code. There was no error, so I assumed it worked, but the hook fires every single time. Is that a bug?**

No, that is the expected behavior. Some Claude Code hook events have no matcher support, and when you add a `matcher` field to one of them, Claude Code silently ignores it. The missing error doesn't mean that the filter took effect.

`Stop` is one of those events, so your hook fires on every occurrence regardless of the matcher value. The same goes for `UserPromptSubmit`, `PostToolBatch`, `TeammateIdle`, `TaskCreated`, `TaskCompleted`, `WorktreeCreate`, `WorktreeRemove`, `MessageDisplay` and `CwdChanged`. Matching on a tool name like `Bash` works on tool events such as `PreToolUse` and `PostToolUse`.